A personal commitment to responsible AI use helps a person navigate ethical complexities. This is one of the key takeaways of Lesson 5, "Being the human in the loop," in Claude Academy's AI Fluency for Students course. The same lesson encourages learners to create a personal AI collaboration policy that reflects their values and states when they will and won't engage with AI.